**Q: I switched off "Allow us to use your voice data" in the Claude app, so my old recordings are wiped now, right?**

No. Switching off **Allow us to use your voice data** only stops new voice mode and dictation recordings from being shared with Anthropic. Anything you shared earlier is not deleted by that toggle.

To remove those earlier recordings, tap "Delete shared recordings" in Claude for iOS or Android, which deletes every recording you've shared. If you leave them alone, Anthropic keeps each shared recording for 30 days, then removes access and deletes it from its systems.